A logistics firm's agent on Opus 5.5 routes delivery exceptions, and the operations lead wants a few seconds shaved off the typical case by moving to a smaller model. She asks what it would cost in correctness.

The Claude Cookbook's latency eval on the Claude API (November 2, 2026) offers one data point. Its baseline was Opus 5.5 at medium effort, 98.4% correct with a p50 (median task time) of 6.2s. At the same medium effort, Sonnet 5.5 cut the median by 2.7 seconds and Haiku 5.5 by 2.2 seconds. Accuracy fell by 3.9 points on Sonnet 5.5 and 2.4 points on Haiku 5.5, so the saved time came out of quality. Sonnet 5.5 beat Haiku 5.5 on time because it wrote far fewer output tokens.

Her team should run both models against an eval of its own exceptions and check accuracy next to the seconds.